Lawyers reviewing a summary written by Claude need to check its points against the underlying documents, and Claude can be prompted to include citations for the legal points it references. A developer looking for guidance on keeping information accurate and explainable can find it in the Claude Cookbook. The page to open is https://platform.claude.com/cookbook/misc-using-citations, known as the Citations recipe.